**Self-test: four scenarios from the Claude Enterprise Plugins API**

Answer each scenario before reading the solution. All assume a Claude Enterprise organization.

**1. A manager asks you to give her team access to a plugin whose `owner.type` is `user`. Can an installation setting do it?**

No. Installation settings control who can use organization-owned plugins. A plugin in a member's personal marketplace is governed by its shares, which the API can read but only the owning member manages, in claude.ai.

**2. A contractor was removed last month, and his account is scheduled for deletion. Are his plugins gone?**

They are still in the inventory under his `user_id`, and they can remain after the account is deleted. Locate them with the `owner_user_id` filter, then review and remove them deliberately.

**3. A member's plugin was synchronized from Git, yet the version being served has not changed. Is that state limited to organization-owned plugins?**

It is not. A waiting version, one that is stored while the served version stays put pending its content scan, can occur on a member-owned plugin after a Git synchronization or a save in claude.ai. Unpinned organization-owned plugins can have one as well, and so can a pinned plugin when the version was saved in claude.ai.

**4. Content scanning is on, and a script sleeps until `served_version_id` equals `latest_version_id`. What is wrong?**

The condition might never become true: a failed scan, or an upload that cancels the wait, can leave the version unserved. It is served only when its `content_scan` reads `completed` with `pass` or `warn`. After that it normally goes out without anyone choosing it.